Switching a Swift app from one Claude model to another can change the effort it gets, even when the app never sets effort, because each model has its own default level for requests that omit it. Explicit settings vary as well: a model may accept some of `low`, `medium`, `high`, `xhigh` and `max`, or none of them. Claude for Foundation Models, in beta, records the accepted levels on each `ClaudeModel` value.